**Four ways to qualify for raw Zoom meeting data**

A Linux app that wants raw data from a Zoom meeting must meet one of four requirements before the Zoom Meeting SDK allows it. The app can be the host, it can be a co-host, or the host can give it recording permission. The fourth route is a recording token, named `app_privilege_token`. This list comes from the Meeting SDK Linux reference in the partner-built Zoom plugin for Claude, published in the anthropics/knowledge-work-plugins repository on GitHub.